**Briefing: access questions about the CloudBees Unify MCP Server**

*What system does the agent reach?*
The agent reaches CloudBees Unify, a DevSecOps platform used to build, release, and secure software. The CloudBees Unify MCP Server is the connector that sits between an AI agent and that platform.

*How does an agent sign in?*
Its marketplace listing states that "Agents authenticate with the same sign-in used for the web interface." The sign-in for the CloudBees Unify web interface is therefore also the one that the agent uses.

*Must an agent receive every tool?*
No. Tool access can be scoped for each request, which leaves the agent with only the tools relevant to the task at hand. The listing words this as a capability: access "can be scoped per request."

*What might a scoped request look like for feature flags?*
Five of the listed feature flag tools are `flag_approval_requests_list`, `flag_configuration_get`, `flag_configuration_conditions_set`, `flag_serve_to_target_group`, and `flag_target_groups_add`. Going by the names, a request to review a flag could be limited to `flag_configuration_get` and `flag_approval_requests_list`. A request about who a flag targets could instead call for `flag_target_groups_add`, `flag_serve_to_target_group`, and `flag_configuration_conditions_set`.

*How do sign-in and scoping relate?*
They address separate questions. The shared sign-in is how the agent authenticates to CloudBees Unify, and per-request scoping determines which tools the agent is handed for a given task.